Notes from a teammate say "click Connect," but the developer of a climbing gym's route-setting agent sees **Needs vault** on the server's card. She is in the Claude Console's Create session dialog box, adding a server reached through an MCP tunnel (a research preview on Claude Platform that carries traffic to MCP servers inside a private network) to a Claude Managed Agents session.

What she does next depends on the server. The gym's route database wants a bearer token, and the tunnel does not authenticate to it. She therefore goes to **Credential vaults** and adds a vault holding a credential for the URL on the card's **Resolves to** line, for example `https://routes.abcd1234.tunnel.anthropic.com/mcp`.

Had the server required no authentication at all, she could have ignored the label, whether it read **Connect** or **Needs vault**.